`notifications/subscriptions/acknowledged` is the first message a Model Context Protocol (MCP) server sends on a `subscriptions/listen` stream over Streamable HTTP, revision 2026-07-28. A client uses `subscriptions/listen` to request change notifications, and the server replies with a Server-Sent Events (SSE) stream. Following the acknowledgment, the stream remains open and carries the notifications the client opted in to, such as `notifications/tools/list_changed`. It lasts until either the client or the server closes it.